**Sending more than one `compaction` block (Claude Messages API)**

A request to the Claude Messages API may carry only one `compaction` block with content in `messages`. If two or more are present, the API rejects the request with HTTP status 400. Keeping the block that the conversation returned most recently, and dropping the others, resolves the problem. The rejection is identified by this code:

```
error_code: "compaction_block_ambiguous"
```